The `unreadable` answer forces a trade-off in the beta file checks of Inference hooks for Claude Enterprise. It appears in a file frame's `sensitivity_labels.type` when the upload can hold a Microsoft Purview label but Anthropic couldn't read one. If the AI security server denies it, the refused files include old Office files with no label, damaged files, and, where no label is readable, encrypted newer Office files and PDFs needing a password or key. If the server allows it, a person can get a file past the label rule, for example by encrypting it.